**My custom skill uploaded to Claude without errors. Am I done?**

There's one more step: test it. Anthropic's recommended practice is to try a newly uploaded custom skill with a few different prompts to make sure it works as expected. For a brand guidelines skill, you might describe a presentation task in your own words, rephrase it another way, and then name the skill outright, as in "Use my brand guidelines skill to create a presentation."

If Claude doesn't use the skill during these tests, verify that it's toggled on in your skills list, that its description clearly explains when it applies, and that its instructions are clear and well-structured.